Google's EFS documentation is where the supported models and the enrollment steps appear for Enterprise Frontier Safeguards (EFS), Anthropic's beta offering on Google Cloud's Agent Platform. It is published at https://docs.cloud.google.com/gemini-enterprise-agent-platform/models/partner-models/claude/enterprise-frontier-safeguards. A different path applies to a platform that intends to offer EFS to its own customers: such a platform follows the Google Cloud setup steps for platforms instead.